A startup founder watching his spending wants to know what a video will cost in credits before he starts generating it.

The QuickDesign CLI answers with its `cost` command, whose full form is:

```bash
quickdesign cost [slug] [--category <c>] [-d <sec>] [-r <res>] [--num <n>] [--json]
```

The command shows model pricing read from QuickDesign's live registry. The slug is optional. When he supplies a slug together with parameters, such as seconds with `-d`, resolution with `-r` or a count with `--num`, it computes the exact credit cost. The `--category` and `--json` flags are also optional. He can therefore run it bare to look over prices, then run it again with a slug and his settings to get the number he will pay.